"Re-verify before responding" is a re-check instruction, a prompt line asking the model to go over its answer again, and it should be avoided on Claude Opus 5. The same holds for "double-check your answer." Claude Opus 5 catches and fixes its own mistakes well with no prompting at all. A re-check line compounds with that existing behavior, so the request costs more while the results are no better than they would have been without it.